**`plugins[i].name` in `marketplace.json`**

`plugins[i].name` is the name of one plugin entry in a Claude Code marketplace file. `claude plugin validate` checks it as follows:

- Spaces give the Error `Plugin name cannot contain spaces. Use kebab-case (e.g., "my-plugin")`.
- Two entries with the same name give the Error `Duplicate plugin name "x" found in marketplace`.
- A reserved name gives the Error `Plugin name "x" is reserved: it passes as one of Anthropic's own`.
- A milder resemblance gives only a Warning, `Plugin name "x" reads as one of Anthropic's own`.